**Anything Docker Compose-specific to watch for when disabling risk detection on a self-hosted Claude Managed Agents server?**

One thing: check `.env`. If it contains a `CMA_RISK_DETECTION__SERVE` line, that line overrides the settings file, including the `serve: false` that you set under `risk_detection` to turn the feature off on the server. Delete the line, then follow the Docker Compose restart step. Mind the double underscore before `SERVE` when you search for the name. Before making any of these changes, resume the paused agents that you want to run again, because the console can't resume them after risk detection is turned off on the server.